`DISABLE_INSTALL_GITHUB_APP_COMMAND` is a Claude Code environment variable that hides the `/install-github-app` command when set to `1`. The command is already hidden when Claude Code uses a third-party provider, meaning Amazon Bedrock, Google Cloud's Agent Platform, or Microsoft Foundry, so the variable isn't needed to hide it in those setups.

```bash
export DISABLE_INSTALL_GITHUB_APP_COMMAND=1
claude
```